Planning a tool-using Claude application in PHP begins with one limit: no Agent SDK is available for the language. The choice of client sets a second limit, because through at least release 1.22.0 of the Anthropic PHP SDK, Amazon Bedrock's `MantleClient` and Microsoft's `Foundry\Client` call for a manual tool loop and a raw schema. Those two clients aside, the SDK covers tool running with the beta `$client->beta->messages->toolRunner()` and offers structured output helpers in the form of `StructuredOutputModel` classes.